**`ModeAgent(model, mode_on=True)` and its first notice**

`ModeAgent(model, mode_on=True)` creates the agent in Anthropic's Python orchestration mode example for the Claude API, with subagent fan-out mode enabled by default. The opening user turn is therefore followed by `MODE_ENTER`, the complete mode text, sent as a mid-conversation system message (supported models and platforms only). Later turns get nothing until the count of user turns since the last reminder hits `TURNS_BETWEEN_REFRESHERS`; then the single line `MODE_REFRESH` goes out and the count restarts.

```python
if not self._mode_announced:
    self._mode_announced = True
    self._turns_since_reminder = 0
    due.append({"role": "system", "content": MODE_ENTER})
elif self._turns_since_reminder >= TURNS_BETWEEN_REFRESHERS:
    self._turns_since_reminder = 0
    due.append({"role": "system", "content": MODE_REFRESH})
```